**A cost dashboard with one multiplier too few**

An internal spending dashboard at a travel-booking startup estimates prompt caching costs by multiplying every model's input price by 0.1. The numbers matched while the team used only Claude Sonnet 5, then began to overstate costs once other models were added.

The price of a cache read, meaning input tokens served from the prompt cache, differs by model. As a share of each model's base input price:

| Share | Models |
| :-- | :-- |
| 2.5% | Claude Fable 5.2, Claude Mythos 5.2, Claude Fable 5.1, Claude Mythos 5.1 |
| 5% | Claude Opus 5.6, Claude Opus 5.5, Claude Sonnet 5.6, Claude Sonnet 5.5 |
| 10% | The default, including Claude Sonnet 5 |

The dashboard needs a per-model rate. Claude Sonnet 5 and Claude Sonnet 5.6 both charge $2 per million input tokens, yet a cache read costs $0.20 per million on the first and $0.10 on the second.